**Sequence of a session started with no disclosure**

This is the order of events that the invention-intake skill, part of the ip-legal plugin in Anthropic's claude-for-legal repository, lays out when the command is run with no argument:

```
/ip-legal:invention-intake
```

**First, the profile.** Claude is told to load the practice profile, which describes the company's IP practice, before turning to the invention.

**Second, one batch of questions.** Since nothing was pasted or uploaded, the skill has Claude ask seven intake questions together, not singly. They cover what the invention is, the problem it solves, how it differs from what came before, who invented it and when, whether it has been publicly disclosed, whether it is in use or planned, and its technology area, such as software, hardware, mechanical, biotech, method-of-doing-business or AI/ML.

**Third, the user's answers.** The public-disclosure question is broad. It reaches publication, a sale, an offer for sale, a conference demonstration, a showing to a customer under an NDA (non-disclosure agreement), a post to a public repo, a write-up in a paper, and inclusion in a product release note. A yes needs a time and a place.

**Fourth, the screens.** With answers in hand, Claude is to walk the screens in order, starting with novelty signals and then obviousness flags. Every screen gets one of three verdicts:

- `✓ clear`
- `🟡 flagged — needs further look`
- `🔴 red flag`

The skill asks for a short explanation of each verdict and tells Claude not to pad it.